Data loss prevention (DLP) is the most common way organizations deploy Inference hooks, the Claude Enterprise feature that obtains an allow or deny verdict before inference runs. In this setup, the organization's AI security server receives the conversation transcript from Anthropic, forwards it to a DLP scanner, and denies prompts that carry regulated or classified material. A denied request never reaches the model.